**Post-incident review: a trip-planning agent that ran far past its expected size**

*What happened.* A travel agent built on the Claude API with Claude Opus 4.8 and thinking turned on answered one traveler's question with nine requests. Each request returned a `tool_use` block, which is Claude's call to a tool, or processed a `tool_result`, which is the application's reply. The team had set `max_tokens` and treated that number as the ceiling for the whole answer. The total was several times higher.

*Why.* All nine requests belonged to a single assistant turn. A tool loop stays one turn until Claude delivers its full response, and a user message that carries tool results only continues it. The API checks `max_tokens` against one request at a time. Nine requests meant nine separate allowances, and the parameter placed no bound on their sum.

The input side grew too. Whatever Claude had reasoned in request one was part of the billed input for request two, and the reasoning from requests one through eight was part of the billed input for request nine. Earlier thinking from the same turn is charged as input whenever a later request carries it.

*Root cause.* The team used a per-request parameter as if it were a per-turn limit.

*Actions.*

1. Keep `max_tokens`, and document it as a limit on a single request.
2. Add a task budget, the feature that gives Claude a target for the entire turn. The runbook calls it a target, because that is how Claude receives it.
3. Change the cost estimate so that each later request in a turn includes the turn's earlier thinking as input.
4. Reject the proposal to delete thinking blocks before returning tool results. Removing all of them costs Claude its reasoning, and removing only some blocks of a run returns a 400 error.